The mockups for a recipe app's new meal planner are finished, and the designer wants a working version to try out. The engineers are committed to other projects for weeks. Can the drawings become running software without someone steering every step?

Anthropic's Product Design team did this with Claude Code, according to the July 24, 2025 article "How Anthropic teams use Claude Code". Team members fed Figma design files to Claude Code and set up autonomous loops. In each loop, Claude Code wrote the code for the new feature, ran tests and iterated continuously.

People stayed involved at both ends. They gave Claude abstract problems, let it work autonomously, and reviewed the solutions before final refinements. In one case, they had Claude build Vim key bindings (the keyboard commands of the Vim text editor) for itself with minimal human review.